# Questions and answers: which Claude API calls can be repeated?

**How is a Message Batch started?**
A Message Batch is a batch of Message creation requests. It is sent to the Claude API with:

```
POST /v1/messages/batches
```

**Can its status be checked again and again?**
Yes. The retrieval endpoint is idempotent, meaning that repeating the call has the same effect as making it once, and it can be used to poll for the batch's completion:

```
GET /v1/messages/batches/{message_batch_id}
```

**Where are the results?**
The response to that retrieval call has a `results_url` field. The caller makes a request to that URL to access the results of the Message Batch.

**Can a response in a Thread be continued twice?**
No. A Thread is a Messages API conversation that a request continues by naming an earlier response in `previous_message_id`, and each response can be continued only once. Naming one that has already been continued produces `thread_already_continued` with HTTP status 400. The request should instead continue from the `id` of the Thread's most recent response.

**Should a failed compaction be sent again?**
If the error code is `compaction_unavailable`, yes. Compaction summarizes conversation content into a `compaction` block, and this code, which carries HTTP status 529, says that it could not be completed for a transient server reason. The stated remedy is to retry the request.